Back from two weeks of leave, an account manager at a design agency faces long email chains with a client and cannot tell whether the project is on track or whether the client is satisfied.

Claude can help through the Microsoft 365 connector, an integration that Anthropic announced on October 16, 2025. With Microsoft Outlook, the connector lets Claude do three things: access email threads, analyze communication patterns and extract insights from correspondence. Anthropic lists the purposes as understanding project status, client feedback or team alignment. The account manager's two questions fit the first two purposes directly. She can ask Claude where the project stands according to the threads, and what feedback the client has given. Before that works, her administrator must enable the connector for the agency, and she must authenticate with her own account.